A session of the anthropics/commerce-agents merchant agent on Managed Agents will wait if the portal leaves any presentation tool call unanswered, even one to `present_suggestions`. The answer is a `user.custom_tool_result`. Before sending it, the portal checks the payload against `merchant_agent/tools/presentation.py`, looks up the change diff, alert records and metric values by id in the business's own systems (the reference join is `merchant_agent/enrichment.py`), and renders them. Plain assistant text, shown as chat, comes as `agent.message`; the presentation calls come as `agent.custom_tool_use`.